An ID beginning with `elst_`, such as `elst_011CZkZEw1jJdr7oATSiWoB2`, identifies Anthropic's eligibility list for Enterprise Frontier Safeguards (EFS, in beta). A platform on Claude Models on Google Cloud (Google managed) downloads that list, matches the end customer against it, and holds on to the ID, because the call that creates the customer's user profile passes it as `eligibility_list_id`. When the end customer can't be found on the list, the platform takes the case to its Anthropic account team.